**Our Claude compliance feed shows `cowork_auto_mode_by_default_enabled` going to true. So every new Cowork task now starts auto-approving?**

That doesn't follow from the value alone. This update type records a change to the organization's "Start new tasks in 'Automatically approve' mode" setting, and the setting's two states aren't symmetrical. While it is off, new tasks don't start in that mode by default. While it is on, or not set at all, Anthropic's default applies. Turning it on therefore leaves the starting mode to Anthropic's default, the same as an unset setting.

You'll find the entry in the `updates` array of a `ClaudeOrganizationSettingsUpdated` activity returned by the Compliance API endpoint `GET /v1/compliance/activities`. Its `current_value` and `previous_value` fields are optional and are each a boolean or null.